Git 2.31 is the oldest git version that Claude Code accepts, as of release 2.1.285, for uploading a local repository for review on macOS and Linux. A checkout created with `--separate-git-dir` is turned away under the same release, where previously an older upload method handled it. These two rules govern uploads made by the `/ultrareview` command.